**How many models does the Console's agent builder support in total? I'm mostly after the Haiku, Mythos and Fable IDs.**

Twenty models are supported in the Claude Console's builder for Claude Managed Agents, and the builder is in beta on all of them. Nine belong to the families you asked about:

- **Haiku:** `claude-haiku-5-5`, `claude-haiku-4-5-20251001`
- **Mythos:** `claude-mythos-5-2`, `claude-mythos-5-1`, `claude-mythos-5`, `claude-mythos-preview`
- **Fable:** `claude-fable-5-2`, `claude-fable-5-1`, `claude-fable-5`

The other eleven are Opus and Sonnet models. Note that one Haiku ID carries a date suffix, `-20251001`, while the other does not, so copy them exactly. You pick the model in the builder's model and system prompt field.